**Gathering information from several open pages**

Compiling details from multiple websites normally means clicking back and forth between tabs. With the Claude in Chrome extension, a person can skip that switching by dragging the relevant tabs into the tab group designated for Claude. Everything in the group becomes visible to Claude together, and Claude can act on those pages as well as read them. The name for this capability is multi-tab functionality.